Directly from a code editor, a user can search through the docs, browse API schemas, read integration guides or troubleshoot issues, according to one plugin page in the Claude marketplace on claude.com. That page belongs to Checkout.com, and the integration that provides these ways of finding information is the Checkout.com MCP. Finding information is one of three uses the page sets out, alongside onboarding guidance and investigating payment operations.